Pro subscribers gained access to Opus 4.5 in Claude Code in two steps. At first, from November 24, 2025, they could reach the model by buying extra usage. From December 3, 2025, the model was included in the Pro subscription. The first step came in Claude Code 2.0.51, the version that added Opus 4.5 and launched Claude Code for Desktop (download at claude.com/download). The second step came in version 2.0.58.